**Is there a template for defining a database tool that Claude's sandboxed code can call? I learn best from a working sample.**

This Python `tools` list enables programmatic tool calling on the Claude API, where Claude writes code that calls your tools inside a code execution container:

```python
tools = [
    {"type": "code_execution_20260120", "name": "code_execution"},
    {
        "name": "query_database",
        "description": "Execute a SQL query against the sales database. Returns a list of rows as JSON objects.",
        "input_schema": {
            "type": "object",
            "properties": {
                "sql": {"type": "string", "description": "SQL query to execute"}
            },
            "required": ["sql"],
        },
        "allowed_callers": ["code_execution_20260120"],
    },
]
```

The custom tool sits beside the code execution tool, which must be version `code_execution_20260120` or later. `allowed_callers` guides Claude to call the tool from code, but it is not a security boundary, so be ready for a direct `tool_use` as well. Models such as `claude-opus-5-6` support the feature; Claude Haiku 4.5 does not.